A board consent can match a company's house format and still lack a substantive precedent behind it. That gap arises when no repository of prior consents is connected and the only material is a set of seed consents kept in `~/.claude/plugins/config/claude-for-legal/corporate-legal/CLAUDE.md`. In that case Claude is to take the format from the seeds and say: "No consents repository is connected, so I'm working from your seed documents for format." It also advises the user to look for an earlier consent of the same action type. These instructions come from the `/written-consent` skill in Anthropic's claude-for-legal corporate-legal plugin.